**A continuation that ignores the half-finished paragraph**

An app asks Claude to go on with a turn that ended mid-block, yet the cut-off words never reached Claude. That is expected: Claude doesn't see an incomplete block unless its text is copied into a `text` block at the end of the `assistant` message. Make that copy, along with the rest of the turn's preparation, before sending. The follow-up `user` message then sits after the complete blocks. This tokenless path is the "Ask Claude to continue" option of Resumable Messages, which is in beta on Claude Platform.